A plumbing contractor's spouse handles the books and wants to know which finance tasks need accounting software connected, and what to do until it is.

The connector map of Anthropic's Small Business plugin answers per skill. A ledger here means MYOB, NetSuite, QuickBooks, Xero or Zoho Books. The connected paths of `month-end-prep`, `invoice-chase` and `tax-season-organizer` each require a ledger. `ap-processor` requires a ledger plus Mail (Gmail or Microsoft 365). `cash-flow-snapshot` requires either a ledger or a payments connector (PayPal, Square or Stripe).

With nothing connected, each has a fallback. `month-end-prep` takes statement or CSV uploads. `invoice-chase` takes an accounts-receivable CSV and returns drafted reminders. `tax-season-organizer` takes CSV or document uploads, and its tax math is US-only. `ap-processor` takes PDF or photo bill uploads and exports the entries. `cash-flow-snapshot` takes a CSV upload.